**Q: What's the fewest steps to get something working on Claude Managed Agents?**

The design notes in `cma-primitives.md`, written for the launch-your-agent Claude Code skill, give a four-step happy path: agent → environment → session → `user.define_outcome`. The agent is the versioned configuration of model, system prompt and tools. The environment is where sessions run, either an Anthropic cloud sandbox or self-hosted. The session is one running instance of the agent in that environment. The `user.define_outcome` event then sets an outcome, which gives the work a self-grading stop condition. The notes add that a technical founder can run curl, the `ant` CLI or the SDK directly, so the skill should expose those tools: "expose it, don't hide it."